**If I subscribe to `agent.thinking` in Managed Agents, I get the model's reasoning streamed into my chat UI, right? I'd like to advertise that.**

No. According to the README of the assistant-ui × Claude Managed Agents quickstart (anthropics/claude-quickstarts), `agent.thinking` is a progress signal that carries no reasoning text in the current API. The quickstart does subscribe to it, and renders the event as an empty reasoning part. That is enough for assistant-ui's chain-of-thought group to show "thinking" activity while the app invents no content to fill it. The README's warning to developers is direct: "Don't promise streamed reasoning text; the API doesn't send it." An interface built on this event can tell users that the agent is thinking, but it cannot show what the agent is thinking.